Readers of an e-book app share margin notes publicly. A developer building a cost calculator for screening those notes has entered one price per model, and the totals look wrong.

Anthropic's content moderation cost estimate uses two rates per model, one for input tokens (the text sent to Claude) and one for output tokens (the text that Claude writes). Both are quoted per MTok, meaning per million tokens:

| Model | Input | Output |
|---|---|---|
| Claude Haiku 5.5 | $0.10/MTok | $0.50/MTok |
| Claude Opus 5 | $5.00/MTok | $25.00/MTok |
| Claude Opus 4.8 | $5.00/MTok | $25.00/MTok |

The calculator needs two lines for each model: input MTok multiplied by the input rate, and output MTok multiplied by the output rate, added together. Claude Opus 5 and Claude Opus 4.8 share the same rates in this estimate. Actual moderation costs might differ from a total estimated this way.